**Q: Doesn't Claude Code turn fast mode off automatically for models that lack it? I switched to Opus 4.8 on the Anthropic API and every request fails.**

It does for most unsupported models, but Opus 4.8 is handled differently. Fast mode for Opus 4.8 was removed on November 30, 2026, and requests on it fail while fast mode is on. When you switch to Opus 4.8, fast mode stays on through the switch. It can also come back on if your saved preference is on and you haven't set per-session opt-in, which resets fast mode each session.

To use Opus 4.8 at standard speed, run:

```
/fast off
```